A product manager at a small scheduling startup is planning the launch of the team's MCP server in the Claude connector directory. She needs to know what happens once engineering presses submit, and whether anyone on her side has to act afterwards.

When an author submits an MCP server to the directory, Anthropic scans it automatically for policy compliance. By default, Anthropic approves it as a Community connector, one of the two labels a directory listing can carry (the other is Verified). Approval is followed by a step that belongs to the author: the author publishes the connector.

Her launch plan therefore needs an owner for publishing after approval. It also needs public documentation, which is required by the publish date; a blog post or help-center article is sufficient.